**Which IDs work on the Compliance API file endpoints?**

*Q: I thought `/v1/compliance/apps/chats/files/*` handled any file in the Claude Compliance API. Most calls succeed, but some generated files fail. What's going on?*

Those endpoints accept three groups of IDs: the ones in a message's `files` array, project file IDs (including `claude_proj_file_...`), and the `claude_file_...` IDs that appear in a message's `generated_files` array. The other form found in `generated_files`, `claude_gen_file_...`, is rejected with a 400 `invalid_request_error`:

```text
Invalid claude_file_id format: 'claude_gen_file_01TbR8wAcCeFhJkLnPqStUvX'
```

To fetch content or metadata for generated files, use `/v1/compliance/apps/chats/generated-files/*` instead. It takes both ID forms.